The API key for a knitting pattern assistant has lived in a Swift constant since the first prototype, and the iPhone release is a week away. That setup is for development only. Anyone can extract a key from a shipped app and make requests billed to your account.

In Claude for Foundation Models, the beta Swift package that brings Claude to Apple's Foundation Models framework on the OS 27 betas, the `auth:` parameter of `ClaudeLanguageModel` sets the credential. `.apiKey` takes a Developer API key scoped to one workspace. `.proxied(headers:)` routes production traffic through your own back end, which adds the credential.

```swift
// Development
ClaudeLanguageModel(name: .sonnet5, auth: .apiKey("YOUR_API_KEY"))

// Production
ClaudeLanguageModel(
  name: .sonnet5,
  auth: .proxied(headers: ["X-App-Token": "..."]),
  baseURL: URL(string: "https://api.example.com/claude")!
)
```

Before release, switch to a proxy or to App Attest (`.appAttest`), which lets a genuine build of the app obtain short-lived tokens without a back end.